Every month, a content coordinator at an online furniture shop repeats the same chain of work for new products: sketch a concept, produce the visuals, clean them up, and deliver finals. He would rather set that chain up once than rebuild it each time. fal Agent, fal's creative agent powered by Claude, supports building creative workflows. According to fal's listing in the Claude Marketplace, it can automate multi-step creative tasks with reusable skills, covering the span from initial concepts to finished assets. Because the skills are reusable, the coordinator can apply the same ones again to the next batch of products. The automation runs across the whole sequence, starting with the concept and ending with the finished asset.